Structural awareness, meaning how a model handles placement within complex design systems, was the second capability that distinguished Claude in evaluations by the marketing platform Gradial. Anthropic's case study on Gradial and Claude Opus 4.7 says the leading models all achieved near-perfect content accuracy. Gradial CEO Doug Tallmadge noted that on tasks requiring precise component nesting, "like placing a content card inside a specific sub-container rather than a generic parent element, Opus often demonstrates better understanding of existing page structure."